Organizations that sign people in with Microsoft Entra ID depart from the standard terminal login setup of a self-hosted Claude Managed Agents server in two places. During application registration, the administrator enters `http://localhost/callback` as the redirect URI, where the usual value is `http://127.0.0.1/callback`. At login time, each developer runs the `cma-server-admin login` command with an extra flag that accompanies this URI, namely `-listen localhost:0`.